A sales director asks Farid, the Claude Enterprise administrator at a catering company, what a rep actually typed into Claude before a mispriced quote went out. Farid pulls the event history he normally uses and finds names, actions, and timestamps, but no words from the conversation.

He is looking at audit logs, which are metadata-only. They record admin and member actions (who did what, and when) and contain no prompts and no completions, meaning neither the member's messages nor Claude's replies. When someone asks for content, metadata alone is the wrong answer. The record Farid needs is the Compliance API, which carries chat data and file content and is enabled by the Primary Owner. It also includes audit log events, so a single record holds both the content and the metadata.